**Common `/code-review` targets**

`/code-review` in Claude Code looks for correctness bugs, and it accepts a target that says what to review. These five forms cover common cases:

```text
/code-review HEAD~15..HEAD
/code-review main...my-feature
/code-review abc1234^..abc1234
/code-review 1234
/code-review src/auth
```

The first reviews your last 15 commits, and the second compares one branch against another. The third reviews a single commit whose hash is `abc1234`. The fourth reviews a pull request by its number, and the fifth reviews a file or directory path.